An on-call helper for a weather-app team reads recent commits on GitHub and posts its findings in Slack. The two logins were set up by different people and are stored separately, and the Go developer fears she must merge them before a single run can use both.

Merging is unnecessary with Claude Managed Agents. Credentials live in vaults, and the `VaultIDs` field of `anthropic.BetaSessionNewParams` in the Go SDK is a `[]string`. One session can attach a single vault, as in `VaultIDs: []string{vault.ID}`, or several:

```go
session, err := client.Beta.Sessions.New(ctx, anthropic.BetaSessionNewParams{
    Agent:         anthropic.BetaSessionNewParamsAgentUnion{OfString: anthropic.String(agent.ID)},
    EnvironmentID: environment.ID,
    VaultIDs:      []string{githubVault.ID, slackVault.ID},
})
```

The vaults hold credentials for the URLs of the MCP servers (services that supply tools to the agent) that her agent declared, here GitHub's and Slack's. The agent definition itself holds no credentials.